The bill for a city recycling-sorting app rose slightly after its developer added one line meant to lower it. Every call sends the same long sorting rules and ends with a resident's one-off question about a single item. The added line was the top-level `cache_control` field, which turns on automatic prompt caching in the Claude API.

Automatic caching puts its breakpoint after that unique ending. Each request pays the cache-write premium (about 1.25×) on bytes no later request reads back, so it is a pure surcharge. The `usage` object shows the signature: `cache_creation_input_tokens` on every request, while `cache_read_input_tokens` never covers the full shared prefix. Retrieved rows or other per-request context at the end cause the same pattern. The fix is to drop the top-level field and mark the end of the shared rules explicitly:

```json
"system": [
  {"type": "text", "text": "<sorting rules>", "cache_control": {"type": "ephemeral"}}
]
```